Now that his developers' Claude Code sessions send usage data straight to the company collector, Farid has to decide how the collector will recognize them. His first idea is to validate the sign-in token that developers already hold for the Claude apps gateway.

That token will never arrive. When a managed policy names a collector through `OTEL_EXPORTER_OTLP_ENDPOINT` for direct export, sessions don't send the developer's gateway session token to it. Authentication goes in `OTEL_EXPORTER_OTLP_HEADERS` instead, set in the same policy `env` block as the endpoint, so Farid puts the credentials his collector expects there.

He should not reach for `otelHeadersHelper`: if it is set in any settings source, exports remain on the gateway relay. Direct export needs Claude Code v2.1.265 or later on each developer's machine.